A forum snippet promises to reveal a tool halfway through a chat, which is what an escape-room hint bot on Claude Haiku 5.5 needs when players reach the final puzzle. The snippet dates from an earlier preview, with a different header and different block shapes.

Both are deprecated and should not be copied. Current mid-conversation tool changes (beta) use `tool_addition` and `tool_removal` blocks, which the SDKs type on `client.beta.messages`. The header is `inline-tools-2026-09-15` (by value or by reference) or `mid-conversation-tool-changes-2026-07-01` (by reference, and the only one on Bedrock Mantle and Vertex). In Python, the bot passes `betas=["inline-tools-2026-09-15"]` to `client.beta.messages.create(...)` and appends this to `messages`:

```python
{"role": "system", "content": [
    {"type": "tool_addition", "tool": {"type": "tool_reference", "name": "final_hint"}},
]}
```

Because the addition is by reference, `final_hint` must already be declared in `tools[]`, with `"defer_loading": True` so that it starts hidden. Claude Sonnet 5 does not support the feature.